"The CSV contains a price column with numeric values" can be checked against a file, whereas "The data looks good" names nothing specific to check. The difference matters when an agent in Claude Managed Agents (beta) iterates toward an outcome, a defined end result, because the grader takes the criteria one at a time and scores each independently, and vagueness makes the evaluations noisy. Explicit, gradeable statements are the recommended structure for the outcome's rubric.